A token usage report with only one row, or with empty dimension fields, reflects what the request asked for. On the Claude API's Get Token Usage By Dimension endpoint (`GET /v1/organizations/analytics/usage`, in beta), leaving out both `group_by[]` and `time_bucket_width` yields one row. Adding dimensions to `group_by[]` produces a row per combination that has usage, and setting `time_bucket_width` splits those rows by time bucket. Dimensions you didn't group by stay unpopulated in the row's `group` object. The rows are of type `BetaAnalyticsUsageItem` and arrive in the `data` array, sorted according to `order_by` and `order`.